**Q: How do I check whether the Claude GitHub App is actually set up for my account before using cloud sessions?**

Open Settings › Connectors › GitHub. The Claude Code 2.1.282 changelog added Claude GitHub App status to that page as a cloud sessions feature. It shows whether the app is installed and whether it is reachable for your account. The page also gives steps to connect, install or reconnect, so if the status reports a problem, the instructions for fixing it are in the same place.